**Skipping hand-written JSON schemas for MCP server tools**

Each tool on an MCP server needs a JSON schema so that Claude can understand and use it, and those schemas are complex to write manually. A Python developer can avoid that work by decorating ordinary functions and letting a library derive the schemas from their signatures. That library is the official MCP Python SDK, which keeps server boilerplate to a minimum and takes care of type validation and error handling as well.